**Worked example: from built-in skills to "Publish to org" in Claude**

Priya works in a Claude Team organization and wants her department's proposals to follow one format. She plans to use a skill, which is a package that gives Claude specialized knowledge or a workflow.

She starts simple, as Anthropic advises. Before building anything, she asks Claude for a few Word documents and watches Anthropic's pre-built Word skill apply itself. That gives her a sense of how skills work before she creates a custom one.

Next she writes a proposal-formatting skill and uploads it in Customize > Skills. A newly uploaded custom skill should be tested with a few different prompts, so she tries "Draft a proposal for the new client," "Turn these notes into a proposal," and "Reformat this draft to our proposal style." All three results match what she expected.

Priya then looks through her skills list to see what she can publish to the organization.

- **Anthropic's Word skill:** built-in skills can't be published by a user.
- **A budget skill that a colleague shared with her:** skills shared with you can't be published by you.
- **A skill she installed from the organization's library:** these are excluded as well.
- **Her own proposal skill:** she created it, yet "Publish to org" is missing.

A missing "Publish to org" button has two possible explanations: the skill isn't one the user created, or the organization's Publishing setting is turned off. The first doesn't apply to her proposal skill, so Priya checks with her organization owner.